Covenant breach risk assessment is an example task for Claude's Databricks connectors, which give Claude access to an organization's data and custom functions through Unity Catalog. The sample prompt, written for an illustrative private equity firm, is: "If we see a 15-25% EBITDA decline across the portfolio, which companies risk covenant breaches? What actions should we take?" After querying the firm's tables with Genie and running its Unity Catalog functions, Claude might respond with a breach risk analysis organized by company and scenario.